**Q: Hi, first week working with Claude's activity feed. Where would a change to "frontier services data use" show up?**

It shows up as one entry in a settings-change activity. The Compliance API endpoint `GET /v1/compliance/activities` returns a `ClaudeOrganizationSettingsUpdated` activity, and its `updates` array contains an object whose `type` is `"frontier_services_data_use_enabled"` when the organization's frontier services data use setting has changed:

```json
{
  "type": "frontier_services_data_use_enabled",
  "previous_value": true,
  "current_value": false
}
```

Read `previous_value` for the earlier state and `current_value` for the new one. Each is an optional boolean or null, so handle true, false, null and an absent field. The schema calls this object `FrontierServicesDataUseEnabled`, but the value to match in `type` is the lowercase identifier.